Luca, a coding bootcamp student, pasted the secret for his Zoom Team Chat bot straight into a JavaScript file to get it running. His mentor asks him to find the recommended place for it.

That secret is the token his server uses to verify that incoming webhooks, Zoom's event requests, are genuine. The Team Chat webhook guide in the partner-built Zoom plugin, in Anthropic's knowledge-work-plugins repository, says to read it from an environment variable named `ZOOM_VERIFICATION_TOKEN` and marks a hardcoded secret as the bad pattern. In the code, the value comes from `process.env.ZOOM_VERIFICATION_TOKEN`:

```javascript
// ✅ GOOD
const SECRET_TOKEN = process.env.ZOOM_VERIFICATION_TOKEN;

// ❌ BAD - Hardcoded secret
const SECRET_TOKEN = 'abc123xyz';
```

Luca removes the literal string from his file and sets the variable instead. The guide adds that an "Invalid signature" error means checking that `ZOOM_VERIFICATION_TOKEN` matches Zoom Marketplace.